Aiko is adapting an existing currency-conversion function so that Claude can use it in her Claude Agent SDK travel app. The function is synchronous and returns a bare number, and she needs to know what shape the SDK expects instead.

The piece she is writing is the handler of a custom tool. It is an async function that runs when Claude calls the tool, and it receives the validated arguments. It must return an object with these fields:

- `content` (required): an array of result blocks.
- `structuredContent` (optional): a JSON object holding the result as machine-readable data.
- `isError` (optional): set to `true` to signal a tool failure.

So the bare number goes inside a block. A minimal TypeScript handler, with a made-up rate, looks like this:

```typescript
async (args) => {
  const converted = args.amount * 0.9;
  return { content: [{ type: "text", text: `Converted amount: ${converted}` }] };
}
```

She passes it as the fourth argument to `tool()`.